`/mnt/project-files` is where a cloud thread in Claude Code Projects (public beta) can read the project's folders and files, which you add in the project's **Context** tab. Every cloud thread also clones the project's repositories and runs in the project's cloud environment. Both of those are set in **Project settings > Environment**, and you can add a repository to the project by asking Claude in the project conversation instead.